**Q: Model/effort combo missed the quality floor in my Claude cost eval. Smaller model or more effort?**

More effort. In the cost walk over Claude model tiers and effort levels, a fail at tier k and effort e lets you presume that all lower tiers fail at effort e too. That is the tier-monotonicity assumption. So stay on tier k and step right, to the next effort level.

Two limits apply after you have an incumbent, meaning a passing cell with cost c*. Enter a higher-effort cell only if its projected cost is under c*, and go no more than one or two notches. Quality tracks effort too weakly to justify a longer chase. A fail within the noise bar of the floor gets re-tested first.